An IT team at a game studio is building an internal dashboard that shows every place where Claude can reach the studio's code repositories from Slack. That access lives in a Claude Tag Bundle, a named set of access such as connectors and repositories. The Claude Tag API (beta, Claude Enterprise only) lists a Bundle's attachments, called targets. In Python:

```python
client = anthropic.Anthropic()

targets = client.beta.organization.claude_tag.bundles.targets.list(
    "capp_011CZkZjLP1cWxj5EtMmdgbq"
)

for target in targets:
    print(f"{target.id}: {target.type}")
```

Targets cover two kinds of attachment only: Slack channels (`slack_channel`) and Slack workspaces (`slack_workspace`). A Bundle attached to anything else leaves no trace in this list. The dashboard should therefore be labeled as showing channel and workspace attachments, and an admin should check claude.ai for the rest.